**Claude Tag memory when a channel switches between public and private**

Claude Tag channel notes, which hold what applies to one Slack channel, stay with that channel when it switches between public and private. Claude keeps reading them and adding to them there. Workspace notes, which Claude reads in every channel of the workspace, aren't withdrawn by the switch: any that Claude saved from the channel while it was public remain in the workspace notes. If they shouldn't stay shared, ask an Owner to delete them from the workspace's memory files in Claude Tag admin settings at https://claude.ai/admin-settings/claude-tag.